**The shape of a skill in the single agent loop kit**

Anthropic's single agent loop kit (GitHub repository `anthropics/single-agent-loop-kit`) is a starter kit for moving a multi-agent system, such as a router in front of specialist subagents, toward one agent loop that loads skills and tools on demand. It is a reference implementation that is not maintained and does not accept contributions. The kit provides a template for new skills at `skill/templates/skill-template.md`.

The template has five parts: YAML frontmatter, a title section, and three sections headed "How to do it", "Rules and why" and "Reference". The file begins with the frontmatter, which has two fields:

```yaml
---
name: short-kebab-case-name
description: What this covers and when to load it, in the words a user would use. One or two sentences. Must not sound like any other skill.
---
```

The `name` is short and in kebab case, meaning lowercase words joined by hyphens. The `description` runs to one or two sentences. It says what the skill covers and when to load it, it uses a user's own wording, and it has to be distinct from the description of every other skill.

Under the title, the body opens with a sentence or two on what a good result looks like. "How to do it" follows, giving the steps that are not obvious, in order, each with the reason behind it. That section names the tools to use and omits whatever the model would do unprompted.

Long material stays out of the main file. The "Reference" section links to files in the skill's own folder, with `reference/policy.md` as the template's example, so that policies, tables and specs are read only when they are needed.